**We have clients in Python, Java, PHP, C# and Go. What's the parameter for starting a Claude Managed Agents outcome at session creation called in each?**

The name is `initial_events` in Python, `initialEvents` in the Java and PHP SDKs, and `InitialEvents` in the C# and Go SDKs. Pass a single `user.define_outcome` event there in the session create request. That one call creates the session and starts work toward the outcome, so no separate events call is needed. The event states the target result and a rubric for grading it:

```json
{
  "type": "user.define_outcome",
  "description": "Build a DCF model for Costco in .xlsx",
  "rubric": { "type": "file", "file_id": "file_01..." },
  "max_iterations": 5
}
```

Outcomes are a beta feature.